Viktor's sync job refreshes a customer's cached record only when its last-modified time moves. A support agent notices that one customer's standing with Anthropic changed while the cache kept the old value.

The job watches `updated_at` on the Claude API's beta `BetaUserProfile`, the record of an end customer created with `POST /v1/user_profiles`. The field says when the profile was last modified, in RFC 3339 format, for example `2026-03-15T10:00:00Z`. It normally also updates shortly after Anthropic gives the profile an approval or withdraws one. Other changes to the statuses that Anthropic reports do not always update it.

Viktor should read the status itself, such as `enforcement_status` or `programs.cyber.status`, and compare it with the cached value instead of relying on the timestamp. Both of those fields are absent under `user-profiles-2026-09-04` and earlier beta headers.